Admin API keys come in two kinds, one for each type of Claude organization. The Console Admin API key manages a Claude Console organization (the type for building with the Claude API) as a whole, and creating one is limited to admins. The Enterprise Admin API key manages a Claude Enterprise organization (the type for Claude apps such as claude.ai) through whichever APIs its scopes cover.